The identifier needed for later steps of Enterprise Frontier Safeguards (beta) customer-owned storage setup, such as activation, arrives in the response to the Admin API's bucket registration. It looks like `estrg_01SDCCSbTxrXDpWc1phhtcfK`. A newly registered bucket reports the status type `pending_configuration`. An example response also carries `display_name`, `provider_config`, `created_at`, and `updated_at`, plus null values for `user_profile_id` and `setup_template_version`. The object's `type` is `external_storage`, meaning Anthropic's record of the bucket. With the Python SDK, where `storage` holds the registration result:

```python
print(f"id: {storage.id}")
print(f"status: {storage.status.type}")
```